**A full disk can stop Claude Code from refreshing a login**

Running out of storage can break sign-in renewal in Claude Code. The disk that matters is the one holding the Claude Code config directory, which is `~/.claude` by default, and an exhausted disk quota on it has the same effect as a full disk. Claude Code states this cause in the error text, which starts with either `Failed to refresh OAuth token:` or `Could not refresh your login:`. Both wordings count as authentication errors.